Contractors, advisors and professional consultants should be able to receive information covered by an NDA, provided they are under similar confidentiality obligations. Employees qualify when they need to know, affiliates qualify if the business purpose calls for it, and disclosure required by law or regulation should be allowed as well. Anthropic groups these four sharing rights under "Permitted Disclosures," the fifth screening criterion of the triage-nda skill in the Legal plugin of its knowledge-work-plugins GitHub repository.